Keeping an agent's web access within bounds in cloud and self-hosted environments alike is done in the agent's tool configuration in Claude Managed Agents. Decide first whether the rule is "only these hosts" or "never these hosts". The former is written as `allowed_domains`, the latter as `blocked_domains`. Add the chosen list to the `web_search` or `web_fetch` entry under `configs` in `agent_toolset_20260401`. Pick one of the two for each entry, because a single entry must not hold both lists.

```json
{
  "type": "agent_toolset_20260401",
  "configs": [
    { "type": "web_search", "name": "web_search", "enabled": true, "blocked_domains": ["ads.example.com"] }
  ]
}
```